**Handling a successful eval case with a missing field**

Suppose a Claude application handles an eval input successfully, but a field that the eval requires, such as `latency_s`, is absent from the result. Writing the row anyway lets a blank or default value pass into the output, where it can be mistaken for data. The runner script should do two things in this situation: raise an error, and leave the row unwritten. A runner built this way is said to fail loud.